**Which version scheme do MCP extensions use?**

*Semver? Dates? What's required for a Model Context Protocol extension?*

Neither is required by SEP-2133, the MCP extensions proposal created 2025-01-21. It says extensions SHOULD be versioned and leaves the exact approach unspecified. An extension, meaning an optional addition to MCP beyond the core protocol, is versioned separately from the core, which allows faster iteration. One related rule is firm: a breaking change MUST come with a new extension identifier, for example `io.modelcontextprotocol/oauth-client-credentials-v2` following `io.modelcontextprotocol/oauth-client-credentials`. Since SEP-2133 is a Final, historical record of the accepted design, check the current MCP specification for requirements added afterward.